How many kinds of arrow should a system diagram use, and how do the lines get their tips? A technical writer preparing an architecture explorer finds both answers in the code map template of the playground skill, which ships in the Playground plugin of Anthropic's claude-plugins-official repository. The template says to define 3-5 connection types, each with a distinct visual style. Arrowheads are made with SVG `<marker>` elements. The example marker contains a triangular polygon filled in the line's color and sets `orient="auto"`:

```html
<marker id="arrowhead-blue" markerWidth="8" markerHeight="6" refX="7" refY="3" orient="auto">
  <polygon points="0 0, 8 3, 0 6" fill="#3b82f6"/>
</marker>
```

Here the fill #3b82f6 is the blue that the template assigns to its `data-flow` connection type.